**Q: How do I spot where my team repeats itself with AI?**

Claude Academy's course "Building effective human-agent teams" suggests an exercise for teams whose members each use AI alone (single-player AI). List three questions your team asks most weeks, then paste them into this prompt:

```
I lead a team of [number] people and today we each use AI on our own. Here are three questions that come up on our team most weeks: [paste your list].

For each one, ask me who else on the team probably asks it too, then describe what goes wrong when our answers differ. Finally, say what would change if one shared AI agent like you answered it once where everyone could see it. Keep it to a short table.
```

If you are taking the course, keep the answer for its last lesson.